**We want those long-running Claude Code jobs limited to senior engineers. Is that possible, and is the feature on already?**

You mean Claude Code dynamic workflows, which let Claude run large engineering tasks such as migrations, audits, and codebase-wide bug hunts from start to finish in one session. They are on for your whole Enterprise organization by default. One run can last for hours and use more tokens than a typical session, so decide which roles should have access.

For members on custom roles, the capability is additive like any other: a role has to grant it before those members can use it. Grant it in the senior engineers' role, and leave it off in the role of any group you want to restrict.